`claude_plugin_listed_web_request_sites_accepted` is a Claude Compliance API activity recording that an admin accepted the new sites in a plugin version for the organization, so that Claude can reach them. `opened_site_count` is a number giving how many sites the change opened. `marketplace_id`, `plugin_id` and `plugin_version_id` identify the marketplace, the plugin, and the version whose sites were accepted. The optional `previous_plugin_version_id` holds the version whose sites the organization had accepted before, and it is unset when there was none.